An eighth-grade English teacher must show his state's exact standard wording on the tiered versions of a lesson, and he worries about getting a paraphrase or another state's text instead.

The `k12-lesson-differentiation` skill (anthropics/k12-teacher-skills) handles this through the Learning Commons Knowledge Graph connector when it is available. Claude is told to resolve the standard with `find_standard_statement`, passing the subject and, when the teacher's state is known, the jurisdiction:

```
academicSubject="English Language Arts"
jurisdiction="<state>"
```

From the chosen standard, Claude extracts three things: the verbatim standard text, its `code`, and its `caseIdentifierUUID`, the identifier that subsequent Knowledge Graph calls require. If the jurisdiction was passed and the graph returns a state-specific standard, the skill says to use that standard's code and text verbatim, so the teacher's materials carry his state's wording.